**Questions and Answers: Workload and Time in the Dext Connector for Claude**

*What is the Dext connector?*
It is an entry in the Claude marketplace for accounting and bookkeeping firms that use Dext, a bookkeeping automation platform. Workflow and team capacity are two of the subjects it covers, alongside client data health, VAT and Corporation Tax positions, and aged debt.

*Can it show where staff hours went?*
Yes. The capacity features report time spent by client, by colleague or across the team. The listing offers "where did the team's time actually go last month?" as a sample question of this kind.

*Can it show which work is slipping?*
The workflow features track flows by assignee, due date or status. From these a firm sees the work that is at risk, in review or still in progress throughout the practice.

*How does this differ from working in the Dext app?*
The listing's claim is that users can ask questions across the whole client portfolio instead of clicking through it, and that the answers are grounded in live Dext data.

*Can a record be changed after a problem is spotted?*
Not through the connector. Its listing says that every tool is read-only and that it neither creates, edits nor deletes records.

*Will every colleague see every client?*
Not necessarily. Each user is limited to the practices and clients that their Dext permissions already let them see in the app.